Default effort on the Claude API is the level a request gets when it sets none, and it is not the same for every model. Claude Opus 5 defaults to `high`. Claude Opus 5.5, Claude Opus 5.6 and Claude Sonnet 5.6 default to `medium`. A Java request can name its level explicitly instead of relying on the model's default, using `OutputConfig` on the `MessageCreateParams` builder:

```java
.outputConfig(OutputConfig.builder()
    .effort(OutputConfig.Effort.HIGH)
    .build())
```